**Reading `404` and `400` around a channel removal**

A `400` on a request to remove a Slack channel from Claude Tag points to the channel removal rules as the thing to check. A `404` on later requests with the channel's `slch_` ID is the expected result of a successful removal. It can appear before all the data is deleted, because settings and Bundle attachments disappear immediately while the remainder is cleared in the background. Both codes relate to Remove Slack Channel in the beta Claude Tag API for Claude Enterprise organizations.